**I assumed AdisInsight in Claude only returns lists of matching drugs and that I'd need to go elsewhere for safety or regulatory history. True?**

No, the connector goes further than search results. AdisInsight for Claude, powered by Springer Nature, gives access to detailed drug profiles. According to its Claude marketplace listing, those profiles include a drug's development history, its adverse events, and its regulatory milestones. So the adverse event and regulatory information you had in mind is part of what the profiles cover. The connector's tool list has both `search_drugs` and `get_drug`.